Installing a large number of Agent Skills does not carry a context penalty for Claude. An untriggered Skill contributes only two things to context, its `name` and its `description`. Both come from the YAML frontmatter, are read at startup in every case, and are placed in the system prompt. This always-loaded layer of discovery information is Level 1, the Skill's metadata.